**Tidying up after a weekend hackathon**

Once a trivia-game hackathon ends, an organizer shuts down the borrowed laptop that ran the question-writing agent's jobs and ticks "cleanup done." A teammate asks whether the test conversations went away with it.

Turning off the machine isn't the same as deleting them. In Claude Managed Agents, a beta feature on the Claude API and Claude Platform on AWS (header `managed-agents-2026-04-01`), sessions are stateful resources, and their transcripts persist until you delete them. To finish the cleanup, the organizer has to delete them deliberately.

The retention status of the product is worth recording accurately too. Managed Agents is not eligible for zero data retention (ZDR), with a single exception: self-hosted Managed Agents under Legacy ZDR. Running a self-hosted worker, as this team did, doesn't meet that exception unless the use also falls under Legacy ZDR.